Customers of a parcel delivery app complain that after they leave a support conversation on their iPhone, they cannot get back into it. Samuel, the on-call engineer, reproduces the problem: starting works, returning does not.

For Zoom Contact Center on iOS, the fast decision tree in the preflight runbook of the partner-built Zoom plugin (anthropics/knowledge-work-plugins) has a line for this case. A failing rejoin or resume points to a problem with lifecycle callbacks, or to a mismatch in the deep-link/scheme configuration.

That gives Samuel two areas to inspect. He checks whether the app forwards its lifecycle callbacks, which the runbook advises for iOS integrations. He then reviews the deep-link and scheme configuration, the settings by which a link opens the app, for values that do not match. The runbook is meant for use before deep debugging, so he moves on to that only if both areas look correct.